**Wildcards in a Claude Tag AWS role's allowed hosts**

A wildcard entry in the allowed hosts of a Claude Tag AWS role connection (the list of AWS hosts Claude may call with the role) matches subdomains and nothing else. `*.s3.us-west-2.amazonaws.com` covers `example-reports.s3.us-west-2.amazonaws.com`, yet it misses `s3.us-west-2.amazonaws.com`. The AWS CLI and SDKs use both address forms for S3, so each region needs two entries:

```text
s3.us-west-2.amazonaws.com
*.s3.us-west-2.amazonaws.com
```

For `us-east-1`, add `*.s3.amazonaws.com` as well. It is the older global S3 address, and some tools still use it in that region.